**Q: All fingerprints from `ssh -v -S none` check out. Claude Desktop was refusing the host key. Next step?**

Retry the connection in Claude Desktop. This applies when every fingerprint that you found on a `Server host key:` line matches the real fingerprint of the machine named in the following `Host '<name>' is known` line. If you connect through a jump host, its fingerprint has to be among those you compared, using `ssh -v -S none <jump host>` when the first output had no `Server host key:` line for it.

Should Desktop refuse the host key again after all of that, get Desktop's logs.